**Resources attach at session creation**

In Claude Managed Agents, the moment a resource such as a memory store attaches to a session is the moment the session is created. A newly made store is therefore mounted by the next session. Anthropic's research-desk workshop in the cwc-workshops GitHub repository runs into this in Act 2: staffing the desk produces the `desk-memory` store after the chat from Act 1 has already started. So that the following session can mount the store, the workshop restarts the conversation with the head of research.